**What should I actually type to get Claude Tag to split a list of issues into separate Slack threads?**

With the issues listed in a channel thread, post this and adapt the wording to your own work:

```text
@Claude for each of these issues, start a new thread in this channel and fix it there. Open a draft PR in each, and post the links here when the threads are up.
```

The prompt tells Claude Tag to create one new thread per issue in the current channel, to do each fix inside its own thread, and to deliver a draft pull request for each one. The last clause asks for the links to come back to the thread where you made the request. Use it for issues that are independent of each other.